Setting speed, effort level, or inference geography for a Managed Agents (beta) agent requires more than a model name. A plain string like `"claude-opus-5-6"` is enough when `standard` speed will do. To set `speed`, `effort`, or `inference_geo`, pass an object with those keys next to `id`. Either form is the value of `model` in `client.beta.agents.create`, shown here as Python arguments.

```python
model="claude-opus-5-6"
model={"id": "claude-opus-5-6", "effort": "high"}
```